The standard handling for Claude Messages API stop reasons doesn't apply to every request. When `stop_reason` is `refusal`, `pause_turn`, `tool_use`, `max_tokens`, or `model_context_window_exceeded`, first check whether the request turned on the beta feature that allows a single turn to stretch over multiple requests. That feature is Resumable Messages, and such requests use its own procedures for these five values.